**Q: We use Claude, Claude Code and Cowork, plus a pile of plugins and connected tools. Do we have to configure inference hooks separately for each one?**

You don't. One inference hooks setup covers your entire organization: Claude, Claude Code, Cowork, and more. That reach includes tool calls made through skills, plugins, and connected tools.

Inference hooks is the Enterprise plan feature in which Claude sends prompts to a server you host for an allow or deny decision under your policy. The check runs inside Claude's infrastructure, without relying on software on employees' devices. If you want tool calls sent to your server before they run, make sure the "Validate tool calls" setting is turned on.